"It's only a small bump. Can we ship the build we already checked?" A release manager at an online fitness studio hears this from a developer who has moved the desktop class app, which hosts Zoom sessions, to a newer Electron version. The Version Drift guide in the Electron Meeting SDK skill of the partner-built Zoom plugin (GitHub repository anthropics/knowledge-work-plugins) gives the rule as step 3 of its control strategy: "Rebuild and smoke test on every runtime change." A smoke test is a quick check that the basic functions still work. The guide's reasoning is that Electron SDK integrations are sensitive to dependency drift, and it lists Electron runtime upgrades and Node ABI changes among the drift vectors. The wording says every change, so the manager asks for a rebuild followed by a smoke test before release.